**Clearing a Zoom breakout room interface when a role is taken away**

When a user loses a breakout room role, the Zoom plugin's example for the Zoom Windows Meeting SDK, in Anthropic's knowledge-work-plugins repository, resets the pointer it had saved for that role:

```cpp
void onLostDataHelperRightsNotification() override {
    std::cout << "[BO] Lost DATA role" << std::endl;
    m_boData = nullptr;
}
```

The other four roles get the same `nullptr` assignment in `onLostCreatorRightsNotification`, `onLostAdminRightsNotification`, `onLostAttendeeRightsNotification` and `onLostAssistantRightsNotification`. All five are parameterless callbacks belonging to `IMeetingBOControllerEvent`.